Manual extended thinking is the Claude API's legacy thinking mechanism, turned on with `thinking: {"type": "enabled"}` and a `budget_tokens` value. It restricts the `tool_choice` parameter, which controls tool selection, to two settings:

```json
{"type": "auto"}
```

```json
{"type": "none"}
```

The `auto` setting is the default. Since no other `tool_choice` value is supported in this mode, a request that uses manual extended thinking cannot force a tool call.